Balancing how capable a Claude Fable 5 response is against how long it takes and what it costs comes down mainly to one setting. Routine jobs can run at `low` or `medium`, the bulk of tasks belong at `high`, and workloads that depend most heavily on the model's capability warrant `xhigh`. The setting that takes these values is called effort.